# Mobile app restriction in Claude Team and Enterprise organizations

An organization on a Claude Team or Enterprise plan can decide whether its members may use Claude Mobile apps with their work account. The control is a setting named Mobile app restriction. Owners, Primary Owners, and users in custom roles with Owner access can set it. Both plans can apply it to the whole organization, but only Enterprise plans can restrict by role.

The setting has three options, and each one treats the mobile apps differently:

| Option | Claude for iOS | Claude for Android | Claude for Intune |
|---|---|---|---|
| No restriction | Works | Works | Works |
| Block unmanaged apps | Blocked | Blocked | Works |
| Block all mobile apps | Blocked | Blocked | Blocked |

Claude for Intune is the only column in which the two block options differ. That app is available for iOS on Enterprise plans, and it has to be set up before anyone can use it. An organization that selects Block unmanaged apps without having set up Claude for Intune leaves its users with no mobile app at all.

Claude Duet's mobile apps have no column of their own because they are treated like Claude for iOS and Claude for Android. Block unmanaged apps blocks them, and so does Block all mobile apps.

The setting covers Claude Mobile apps only. Claude Desktop is unaffected, and so is Claude on the web. A member who is blocked from Claude for Android, for instance, can still open the browser on the same phone and sign in to Claude there.